As a matcher, `audience` checks the `aud` claim of an incoming JWT for a Workload Identity Federation rule on Claude Platform. It passes when `aud` contains the exact string, or when any element of an `aud` array matches exactly. It cannot be the only entry in the rule's `match` block: `subject_prefix`, `claims` or `condition` must be set too. This guards against rules that would accept every token from an issuer.